A deploy script for a cinema chain's showtime bot switches customers to a new workspace the instant a file appears in the company's S3 bucket. That trigger fires too early.

The workspace uses Enterprise Frontier Safeguards (EFS), a beta feature on Claude Platform on AWS. The first new object under `slab/` or `safeguards-data/slab/` in the bucket selected under **Sealed Safety Data storage** starts a 10-minute wait, and real traffic follows only after it. If the object lands at 9:05, the switch happens at 9:15 or later. Until then, send only test requests without sensitive data.

Before the selection takes effect, Sealed Safety Data (encrypted prompts, responses and model reasoning) might go to Anthropic-managed storage, even from a new workspace. If another workspace already writes to that bucket, new objects prove nothing about this change, so ask your Anthropic account team first.